**Granularity, confusion and uncertainty in MCP SDK classification**

Too much granularity, user confusion and user uncertainty each ruled out one way of classifying Model Context Protocol (MCP) SDKs. Scoring by percentage fell to the first problem, and it also could not reflect qualitative matters such as support. Describing SDKs through a set of properties fell to the second, since the properties would overlap. Leaving things ad hoc, with no formal system, fell to the third. The proposal that weighed these options and chose tiers instead was SEP-1730, SDKs Tiering System, created on 2025-10-29.